Projection schedules at a cinema chain have stopped syncing to theaters. A group for emergency responders already exists in the company's Claude Enterprise organization, with a custom role granting broader access, and the developer wants the paging tool to place the on-call engineer in it by code.

The RBAC group members method in the Python SDK's beta namespace does that. The group ID goes first as a positional argument, and the member follows as `user_id`:

```python
client = anthropic.Anthropic()

member = client.beta.organization.rbac_groups.members.add(
    "rbac_group_01UvWxYzAbCdEfGhIjKlMn", user_id="user_01AbCdEfGh"
)

print(f"user_id: {member.user_id}")
print(f"rbac_group_id: {member.rbac_group_id}")
```

The result carries `user_id` and `rbac_group_id`, the two values needed to remove the engineer at incident close with `DELETE /v1/organizations/rbac_groups/{rbac_group_id}/members/{user_id}`. If the same tool also raises spend caps through the Spend Limits API, one Admin API key can serve it, provided the key has the scopes of every API that it calls.